A chat app can go without a database when its backend already stores each conversation. In the assistant-ui quickstart from Anthropic's claude-quickstarts repository, Claude Managed Agents sessions fill that role, so the app only has to hand their contents to the UI. The session list becomes the sidebar through assistant-ui's `useRemoteThreadListRuntime`, and the message array folded from a session's event log reaches the thread through `useExternalStoreRuntime`.